During a delivery incident, a developer on a messaging team asks for a chart of failed sends and expects a running total since the morning.

The charts reference of the claude-tag-oncall plugin for Claude Tag (`references/charts.md`) tells Claude to draw something else. Its volume graph, which shows the one metric an incident moved over time, is plotted as a rate and never as a raw cumulative count. Two forms of rate are allowed. One is events per second. The other is a count per bin, meaning per time bucket, and in that case the conversion from bin to day is stated once in the caption. For counts, the y-axis starts from 0.

Under these rules the developer's chart shows failed sends per second or per bin on a zero-based axis, in place of the running total.